**Agent's own model is fine, but creating a session still returns 400**

*My top-level Claude Managed Agents agent uses a supported model. It lists a research agent that's on a model retired last week. Could that be what blocks session creation?*

Yes. In Claude Managed Agents (beta), when a listed agent uses a retired model, creating a session with the agent that lists it returns a 400 error.

Two updates fix it, in this order. First, update the research agent to a supported model, which gives it a new version. Second, update the top-level agent so that its list references that new version. The first update alone isn't enough, because a listing agent keeps the old version of the agent it lists. The top-level agent also gets a new version, so move any version pins or scheduled deployments that use it.